# Troubleshooting: `@Claude` doesn't work in a Slack channel

Claude Tag is Claude working inside Slack, and people call on it by mentioning `@Claude`. Three symptoms point to three different fixes, and the first two go to different admins.

**Symptom: typing `@Claude` doesn't bring up Claude with an APP badge.**
The Claude app hasn't been installed in your Slack workspace. The person to ask is your Slack admin, who can install it.

**Symptom: the mention sends, but no reply arrives.**
Take this one to your Claude organization admin. Ask them to enable Claude Tag for the channel where you posted, and send them the Claude Tag setup guide along with the request.

**Symptom: Claude replies, but the tool your task depends on isn't available.**
Claude Tag reaches tools through connections. A connection is a tool that an admin has linked for the channel, and every connection opens up a category of work. To list the ones your channel has, post this:

```
@Claude what can you access from this channel?
```

When the tool you need is absent from the answer, an admin can add it.

**Related complaint: "I have to type the same request every week."**
This isn't a fault. Any Claude Tag use case can be configured to run on a schedule or to watch the channel, so nobody has to ask each time. Routines are the feature that turns a use case into a scheduled job.

| What you see | Who fixes it | The fix |
| :- | :- | :- |
| No **Claude** entry with an **APP** badge | Slack admin | Install the Claude app |
| Mention sent, no reply | Claude organization admin | Enable Claude Tag for the channel |
| Tool missing from the channel | An admin | Add the connection |